The auto mode classifier in Claude Code, which reviews tool calls in place of routine permission prompts, resolves its `autoMode` rules in four tiers of precedence:

1. `hard_deny` rules block first, and neither user intent nor `allow` exceptions apply.
2. `soft_deny` rules block next, though user intent and `allow` exceptions can override them.
3. `allow` rules override matching `soft_deny` rules as exceptions.
4. Explicit user intent, meaning a message that directly and specifically describes the exact action, overrides the remaining soft blocks.